The `/claude-api` command, followed by a short instruction, asks Claude to report which parts of a project would break on Claude Sonnet 5.6:

```text
/claude-api list what breaks moving to claude-sonnet-5-6. Don’t edit code.
```

The first sentence names the target model, `claude-sonnet-5-6`, and requests a list of breakages. The second sentence tells Claude to leave the code unchanged, so the result is a check rather than a migration.